**Design note: client configuration for Claude Platform on AWS across SDK languages**

Consider a team that calls Claude Platform on AWS from services written in several languages. The platform is operated by Anthropic, and AWS handles authentication. Each client needs a workspace, a region and a credential, and the team must pick how to supply them.

**Authentication.** Deployed services use AWS IAM with Signature Version 4 (SigV4) request signing. It is the platform's primary method, and it integrates with the IAM policies, roles and auditing that the team already has. Developers may use API keys for scripts and local work. Mixing the two is practical because both share one base URL and one request format.

**Workspace and region.** A workspace lives in exactly one AWS region, and all AWS commercial regions are supported. SDK clients automatically read two environment variables, so each deployment sets its workspace ID and the matching region:

```bash
export ANTHROPIC_AWS_WORKSPACE_ID='wrkspc_01AbCdEf23GhIj'
export AWS_REGION='us-west-2'
```

**Explicit options.** A client can take the region or the API key at creation instead. The names differ by language:

| SDK language | Region option | API key option |
| --- | --- | --- |
| Python | `aws_region` | `api_key` |
| TypeScript | `awsRegion` | `apiKey` |
| PHP | `awsRegion` | `apiKey` |
| Go | `AWSRegion` | `APIKey` |
| Java | `.region()` | `.apiKey()` |
| C# | `AwsClientOptions.AwsRegion` | `AwsClientOptions.ApiKey` |
| Rust | `.region()` | `Auth::ApiKey` |

The environment counterpart of the key option is `ANTHROPIC_AWS_API_KEY`. The team prefers variables for shared configuration because their names stay the same while the option names change from one language to the next.